# Comparing the Roll-Forward Schedules in the model-builder Formula Reference

A roll-forward starts from an opening balance, applies additions and reductions, and arrives at a closing balance. The `formulas.md` file of the 3-statement-model skill (model-builder plugin, `anthropics/financial-services`) uses this pattern for many accounts, and they differ in what drives each movement.

| Schedule | Added | Subtracted |
|---|---|---|
| Accounts receivable (AR) | Revenue | Cash Collections (plug) |
| Inventory | Purchases (plug) | COGS |
| Accounts payable (AP) | Purchases (from the inventory calculation) | Cash Payments (plug) |
| Gross PP&E | CapEx | Nothing |
| Accumulated depreciation | Depreciation Expense | Nothing |
| Debt | New Borrowings | Repayments |
| Retained earnings | Net Income and SBC | Dividends |
| Net operating loss (NOL) | NOL Generated | NOL Utilized |

The three working capital schedules each contain a plug, the item solved for so the schedule balances. They are also chained, because the purchases found in the inventory schedule feed accounts payable.

The two fixed-asset schedules only grow. Net PP&E is found afterward, as gross PP&E minus accumulated depreciation.

Debt drives a second figure: Interest Expense = Avg Debt Balance × Interest Rate, with the beginning balance recommended to avoid circularity, or iteration where circular references are enabled.

Retained earnings in its full schedule adds stock-based compensation (SBC). The file's core linkage summary omits it and reads Prior RE + Net Income − Dividends = Ending RE.

The NOL schedule has a starting rule. For a new business or first modeled period the opening balance is 0. NOL Generated equals ABS(EBT) when pre-tax income (EBT) is negative and 0 otherwise, so only realized losses raise it.